Rate Limits API authentication follows the rules of the Claude Admin API, since its endpoints are part of that API. Three kinds of credential work: a Console Admin API key, an access token carrying the `org:admin` scope, and a personal or service account key scoped to the organization. The third kind has the permissions of its user or service account and no others. Keys scoped to a single workspace don't work, and that includes workspace keys.